Since a first publish of a big React component library can take hours, Noor decides to hand the job to a Claude Code cloud session and close her laptop. The run comes back unable to publish.

The kind of session is the problem. `/design-sync`, the Claude Code command that publishes a React design system's components to claude.ai as a Design System artifact, needs a local session. Cloud sessions can't sync to an artifact, and neither can sessions started with `claude remote-control`.

The local session must also be one where artifacts are available for her plan and sign-in. Artifacts are offered on Pro, Max, Ultra, Team and Enterprise plans. Noor starts a new local Claude Code session in the repository on her own machine and runs `/design-sync` there.